Claude model tier order is not a reliable guide to cost order, because the measured cost bands of adjacent tiers overlap. In one eval program, the top tier at low effort was run twice and cost about 0.8× and about 1.5× as much per run as the mid tier at medium effort. The mid tier's figure came from a single draw. In both draws the top tier solved more cases.